The append-only rule on Claude Opus 5.6 covers tool schemas. When a thinking block is sent back, the API runs a prefix check to confirm that the `system` prompt, `tools` and earlier messages haven't changed, and by default a failing request returns a "bound to a different conversation" 400 error. Changing a tool's schema counts as an edit, including a change made to remove nonstandard keywords. Make such changes in new conversations where possible.